When a request from Claude arrives in a customer's private network through MCP Tunnels (private beta), something has to end the inner TLS encryption, check the upstream IP address, and decide which MCP server receives the request. The subdomain determines that choice of server, and the IP check helps guard against SSRF, a request forgery attack. All three tasks are handled by the MCP Gateway, which Anthropic supplies and the customer runs.